**Giving a plugin-generating command more time in Claude Code**

By default, Claude Code waits 60 seconds for a shell command that reports a plugin's directory, and it handles that directory in `copy` mode. A maintainer can set `timeout` to any whole number of seconds between 1 and 600, or change `mode` to `link`. The text in `command` is limited to 500 printable ASCII characters and can't contain four or more spaces in a row. These are the fields of the `command` plugin source in `marketplace.json`, shown here with 120 seconds allowed:

```json
{ "name": "formatter", "source": { "source": "command", "command": "my-tool claude-plugin-path", "timeout": 120 } }
```